Tool schemas, the tool runner, the URL checks wrapped around a developer's policy, and the refusal of any tool a driver lacks all come from the Anthropic SDK. What remains for a driver is the browser work. In one minimal case that means `navigate` (done when the document is parsed), `read_page` (headings, links, buttons and form controls tagged with `ref_N`), `left_click` (ref or coordinate), `get_page_text`, `wait`, and a `browser_state` report for a single tab. That case is the example driver in the Browser Toolset Quickstart of anthropics/claude-quickstarts.